A "Continue." follow-up starts a new agentic turn under the Claude API's task budgets beta (header `task-budgets-2026-03-13`). It typically comes after Claude has ended its turn, for example because the budget ran out:

```json
{ "role": "user", "content": "Continue." }
```

The message carries no tool results, so the new turn gets a fresh budget. One caveat applies today: the countdown still counts the history of earlier turns for as long as that history remains in the context.